**Q: Why does the estate brief list dollar amounts beside each effective tax rate instead of only giving me the percentage?**

The amounts are there so you can check the rate yourself. In its prior-year tax look-back, the estate-and-tax-brief skill in Anthropic's Claude for Financial Advisors plugin requires every effective rate to be reported together with the tax dollars and the income amount behind it. The stated purpose is that the advisor can reproduce the arithmetic, and the skill's wording rules out the short form: "never a bare percentage". Wherever an effective rate from the household's filed tax year appears, Claude is instructed to show both supporting figures with it.